The self-hosted Agent Proxy for Claude Code (public beta) doesn't support two kinds of git and GitHub traffic: git over SSH and GitHub's GraphQL API. Since the GitHub CLI's `gh pr` commands call GraphQL, they fail in sessions behind the proxy. Claude can still open pull requests if you give sessions access to GitHub's REST API, which takes some setup, as does other git and GitHub access through the proxy.